**Effects of Finish without terms**

**Finish without terms** exits the terms screen in Enterprise Frontier Safeguards (EFS, beta) setup on Claude Platform. Where the Verification Portal doesn't show that button, **Cancel** takes its place. With either button:

* The use marked for each organization is kept.
* The terms can still be accepted later.
* No new organization is created.